Six single-cell datasets sit on a research engineer's drive, and he is tired of pasting the same dozen commands for each one. He would like one call that does the whole cell-fate analysis without altering the data object he passes in.

The veloVI reference in the scvi-tools skill of Anthropic's bio-research plugin defines such a function for RNA velocity, which infers future cell states from spliced and unspliced RNA counts. Its signature and defaults are:

```python
def run_velocity_analysis(
    adata,
    spliced_layer="spliced",
    unspliced_layer="unspliced",
    n_top_genes=2000,
    max_epochs=500
):
```

`adata` must hold the spliced and unspliced layers, `n_top_genes` sets the number of velocity genes, and `max_epochs` sets the training epochs. The function starts with `adata = adata.copy()`, so it works on a copy. It returns two things, the AnnData with velocity and the trained model:

```python
adata_velocity, model = run_velocity_analysis(adata)
```